Which batch just finished, and how did it go? The operator console of a recipe-database cleanup tool needs one log line with both answers, and today its developer hunts for them in the agent's chat text. When a Claude Managed Agents (beta) session uses dynamic workflows, where the agent starts workflow runs for work with many pieces, the event stream reports this directly.

The `workflow_run.status_ended` event names the run in `workflow_run_id` and carries a `result` object. Reading `result.type` shows how the run ended. In TypeScript:

```typescript
for await (const event of stream) {
  if (event.type === "workflow_run.status_ended") {
    console.log(`Run ${event.workflow_run_id} ended: ${event.result.type}`);
  }
}
```

Python reads the same fields as `event.workflow_run_id` and `event.result.type`. A `workflow_run.error` event doesn't mark the end of a run, so the console writes its line only on `workflow_run.status_ended`.